Nadia is a backend developer who would rather manage her company's recording buckets from code than click through Zoom's portal each time one changes.

Her app uses Bring Your Own Storage (BYOS), the Zoom Video SDK feature that saves cloud recordings directly to Amazon S3. The Zoom plugin for Claude points to the Video SDK BYOS Storage APIs, which manage storage locations through four endpoints:

```
GET /v2/videosdk/byos/storage
POST /v2/videosdk/byos/storage
PATCH /v2/videosdk/byos/storage/{storageId}
DELETE /v2/videosdk/byos/storage/{storageId}
```

`GET` lists the storage locations and `POST` adds one. `PATCH` updates a location and `DELETE` removes one, both identifying it by `{storageId}` in the path. Zoom's reference for these endpoints is at https://developers.zoom.us/docs/api/video-sdk/#tag/byos-storage.